Every night, a marketing analyst's cloud scheduled task in Claude Code pulls figures from a vendor's reporting API. This morning the run failed with `ENOTFOUND`, as though the site didn't exist, and a second request came back with a `403`.

In a Claude Code cloud session or cloud scheduled task, a `403` or a DNS error such as `ENOTFOUND` can mean the requested host isn't on the cloud environment's allowlist, the list of hosts the environment may reach. This response confirms the block:

```text
HTTP 403
x-deny-reason: host_not_allowed
```

Her `403` has no such header, but that doesn't clear the allowlist, because not every blocked request's `403` carries it. To confirm, she checks the vendor's hostname against the allowlist of the cloud environment that her task uses.